Claude for PowerPoint is best started with the template already applied to the deck, before Claude is asked to generate any content. The add-in reads the slide master, layouts, fonts, and color scheme in the open deck and uses them when it generates or edits slides. Loading a client or corporate template first gives it those elements to work from.